About 10 minutes is the limit for demonstrating a task when recording a skill in Cowork in Claude for Mac (Pro, Max, Ultra, and Team plans). Running out of time does not throw the work away: the session ends and Claude receives whatever was captured up to that point, just as if the user had clicked "Done." The warning comes with roughly a minute remaining, as a countdown in the capture bar, which also signals active recording and tallies the steps.